**Q: Am I right that return policies are handled by the same skill as promotions and shipping in the Google Merchant Center by Markifact plugin for Claude? The name doesn't mention returns, so I wanted to check.**

You are right. The `google-merchant-center-promotions-shipping` skill manages Google Merchant Center promotions, shipping and returns through Markifact, even though returns are missing from its name. On the promotions side, it is used for promotion setup and checks. For shipping, it covers shipping rates and delivery times. It is also used for return policies and for regions. Setting up a promotion, adjusting a shipping rate and working on a return policy therefore all go through this one skill.